**How many tools ship with the Pendo connector for Claude, and what are they called?**

There are eleven. The Claude marketplace listing for the Pendo connector, which links Claude to Pendo's product analytics and behavioral data, names them as follows:

- accountMetadataSchema
- accountQuery
- activityQuery
- guideMetrics
- list_all_applications
- pes
- searchEntities
- segmentList
- sessionReplayList
- visitorMetadataSchema
- visitorQuery

Three of the names end in "Query" (accountQuery, activityQuery and visitorQuery), two end in "MetadataSchema", and two end in "List". One name, list_all_applications, is written with underscores, and pes is a single lowercase word.